**Web search and web fetch entries in a ported agent definition**

Web search and web fetch are unavailable as built-in tools in Claude Managed Agents on Amazon Bedrock (beta), and the agent toolset's `configs` field (`Configs` in C# and Go) must not mention them. The rule covers every kind of entry. A request that names either tool gets a 400 error, including a request whose entry exists only to switch the tool off. When you bring an agent definition over from the Claude API, delete those entries instead of editing them.